A contractor helping a nonprofit tidy up its tools tries to remove a credential from a Claude Tag Bundle through the Claude API. The request is refused with HTTP 403, and she wonders whether the credential can be removed at all.

It can, by another route. The value of `error.details.error_code` in the response body is `claude_tag_credentials_not_enabled`. The beta Delete Bundle Credential endpoint (`DELETE /v1/organizations/claude_tag/bundles/{bundle_id}/credentials/{credential_id}`) returns that code, with status 403, when Bundle Credentials are not enabled for the organization. In that situation, an organization owner can delete the credential in claude.ai.

Her next step is to ask one of the nonprofit's organization owners to do the deletion there. She should read the code carefully first, because a similar-looking one, `claude_tag_writes_not_enabled`, is a separate 403 error on the same endpoint.